MCP Server Cards and the `server/discover` RPC are two discovery mechanisms in the Model Context Protocol (MCP), contrasted in SEP-2127, a proposal created on 2026-01-21. Server Cards offer out-of-band, HTTP-oriented discovery through public, cacheable and indexable metadata that can tell a client where to connect. `server/discover` offers live, in-protocol discovery that works consistently across transports, but only once an endpoint is known and reachable.